Smooth UX, Thinh Le's plugin for making React and Next.js web apps feel responsive, appears in two categories of the Claude marketplace: Engineering and Code. Its developer tier is Verified. In the marketplace, that tier marks plugins that come from developers whose identity Anthropic has verified.